**The `mcp-client` prefix marks a connector version**

`mcp-client` is the prefix shared by the beta headers of the MCP connector, which lets the Messages API reach remote Model Context Protocol (MCP) servers without a separate MCP client. Names such as `mcp-client-2025-11-20`, `mcp-client-2026-09-15` and `mcp-client-2026-11-21` each switch on a different version of the connector. Select one that your platform accepts. Beta headers for other features go in the same request alongside it, in the `anthropic-beta` HTTP header.